Switching a usage-reporting job from a key to an access token changes how the credential reaches the beta Usage and Cost Analytics API. A direct HTTP request drops the `x-api-key` header and carries this one in its place:

```text
authorization: Bearer your-access-token
```

Jobs that run on the SDK or the `ant` CLI need an environment change. Both tools prefer the key if they find a key and a token together, so `ANTHROPIC_API_KEY` must be unset, and the token is supplied in `ANTHROPIC_AUTH_TOKEN`.